**Turning "wants to schedule a demo" into `true`**

An email saying that John Smith wants to schedule a demo contains no literal yes-or-no value, yet application code often needs one. Declaring a boolean field in a JSON schema gets it. Given that email and the schema below, Claude Opus 5.6 answered with "John Smith", "john@example.com", "Enterprise" and `true`, which PHP's `var_dump` reports as `bool(true)` once decoded.

```json
{
  "type": "object",
  "properties": {
    "name": {"type": "string"},
    "email": {"type": "string"},
    "plan_interest": {"type": "string"},
    "demo_requested": {"type": "boolean"}
  },
  "required": ["name", "email", "plan_interest", "demo_requested"],
  "additionalProperties": false
}
```

The Claude API feature responsible is structured outputs, with the raw schema passed in `output_config.format`.